Afraid of losing the trail, the developer of a tabletop-game encounter builder wrote a script that races to copy every message into a local text file before the agent's run ends. The script sometimes crashes, and he worries that those runs are gone for good.

They are not. His agent uses Claude Managed Agents (in beta, with the `managed-agents-2026-04-01` header), where work takes place in a session. A session is a stateful resource, so its transcript stays stored until the developer deletes it. The end of a run does not remove it.

The same rule hands him a chore: transcripts from throwaway test encounters remain until he deletes them, so cleanup belongs in his routine. Claude Managed Agents is not eligible for zero data retention (ZDR), except for self-hosted Managed Agents under Legacy ZDR. He drops the race and schedules periodic deletion of unwanted transcripts.